**Q: We've finished a latency search on our Claude-powered app and locked in the model and effort. Do we throw away the hill-climbing setup now?**

Keep it. The eval hill-climb loop, where you apply one change, rerun a fixed eval and compare, still has two jobs in latency work. The first is its saved state: the on-disk record of rounds, which survives interruptions and shows what was tried. The second is prompt text. With model and `effort` fixed by the latency search, which is exactly where you are, the loop is the way to climb prompt-text changes round by round. The order matters, because prompt climbing comes after the search has settled the model and effort.